**Q: I figured a page called "Model deprecations" would only list Claude models that have already been shut off. Since Claude Sonnet 5 still works for us, it won't be on there, right?**

The page is broader than its title suggests. "Model deprecations" on Claude Platform covers every Claude model, with lifecycle status and retirement commitments for each. A legacy model such as Claude Sonnet 5 (`claude-sonnet-5`), which remains available with the status Active (legacy), can be looked up there alongside the rest.

That makes it the place to compare. If you're weighing Claude Sonnet 5 against another Claude model, you can read both models' status and retirement commitments on the same page: https://platform.claude.com/docs/en/about-claude/model-deprecations.